**`Memories.Update` for Bedrock memory stores (Anthropic Go SDK, beta)**

`client.Beta.Bedrock.MemoryStores.Memories.Update` updates an existing memory in a Bedrock memory store. The HTTP method behind this beta call in the Anthropic Go SDK is POST: it sends `POST /v1/memory_stores/{memory_store_id}/memories/{memory_id}`. The caller supplies a context, the memory ID string and an `anthropic.BetaBedrockMemoryStoreMemoryUpdateParams`, and receives `*anthropic.BetaManagedAgentsMemory` and an `error`.

```go
client.Beta.Bedrock.MemoryStores.Memories.Update(
    ctx context.Context,
    memoryID string,
    params anthropic.BetaBedrockMemoryStoreMemoryUpdateParams,
) (*anthropic.BetaManagedAgentsMemory, error)
```